**Confidential client with a desktop front end. After Sign in with Claude, can my back end just set a session cookie as it does for the website?**

Return the session in the response body instead, not as a cookie. When Sign in with Claude (beta) completes on the user's device, your client type determines where Steps 3 to 5 happen. Those steps exchange the code, validate the ID token, and create or link the account.

- **Confidential client (yours):** The back end runs them. The app sends it four things: the code, the code verifier, the `nonce` and the redirect URI.
- **Public client:** The app runs them itself.

In both cases the app receives the callback and checks `state` and `iss` first.